An FP&A lead never knows which morning the close export will appear in SharePoint, so he checks the folder daily. A Claude scheduled task, set for weekdays at 8:00 AM, can do the checking and run his saved /variance-commentary skill:

```
If a budget-vs-actuals export was added to the Close folder in SharePoint since 8:00 AM on the previous weekday, run /variance-commentary for cost center 410 and the month it covers, using that export. Make the draft a doc, in the order of commentary-template.docx. Do not send or post anything.
```

He changes the folder and file names to ones Claude can open through his connectors. Since scheduled tasks run when no one is watching, this task suits only an export his team doesn't treat as sensitive. Otherwise he runs the skill himself after close.